A hotel group runs Slack across several workspaces, and its operations developer has been checking Claude's configuration by opening channels one at a time. Management now wants a single inventory of settings for the whole organization.

The Claude Tag API (beta, Claude Enterprise organizations only) builds it from list calls:

1. Call List Slack Workspaces with `include_inherited` set to `true`, so values include those passed down from higher levels.
2. For each workspace, call List Slack Channels the same way, sending Slack's own workspace ID from `slack.workspace_id`.
3. If the organization connected a Slack Enterprise Grid, also list the channels stored under the Grid's ID.

Every page of each list has to be read, or the inventory may be incomplete. The lists hold only channels that are set up; any other channel stores no settings and follows its workspace. In Java and PHP the parameter is `includeInherited`, and in C# and Go it is `IncludeInherited`.